The founder of a small grant-writing tool worries about one scenario: a heavy-usage nonprofit can't pay for its Claude requests, and the charges quietly fall back onto her own account. She starts sketching a guard against it.

Linked billing (Claude Platform OAuth, beta) has no such fallback. When a request carries `billing_policy` set to `{"type": "billing_policy", "bill_to": "user_profile"}` and the `user-profiles-billing-2026-10-01` beta header, the Claude API has two outcomes: the customer is billed, or the request is refused. The operator, meaning her organization, is never charged in the customer's place.

Her code should handle refusals. On `/v1/messages`, the reason appears in `error.details.error_code`, with values such as `user_profile_billing_not_authorized`, `user_profile_not_billable` and `linked_organization_spend_limit_reached`, and the app can branch on it.